**Changing where an approval is saved without a mouse in VS Code**

Suppose a permission prompt in the Claude Code extension for VS Code shows an option labeled "all projects", and you want the approval saved somewhere else. With Claude Code v2.1.268 or newer, move focus to that option and use the `Left` or `Right` arrow key to change it. Only some options save an approval, and those state the location in their label, with "this session" being another example.